**Installing Claude Desktop across Windows devices for Claude for Government**

An IT administrator rolling out Claude for Government to Windows devices installs Claude Desktop for the whole machine. Two aids are available from Anthropic for this work: scripts for Intune and an installer that works offline. The package that gets deployed machine-wide on each Windows device is the Claude Desktop MSIX package.